`client.beta.sessions.retrieve` returns the details of a single Claude Managed Agents session in the Python SDK. It accepts a `session_id`, an identifier such as `sesn_011CZxAbc123Def456`, and the returned object includes `status` and `usage`. Its companion, `client.beta.sessions.list()`, lists sessions and can be called with no arguments.

```python
session = client.beta.sessions.retrieve(session_id="sesn_011CZxAbc123Def456")
print(session.status, session.usage)

sessions = client.beta.sessions.list()
```